**Can I remove a picture after sending it to Claude, and is it used for training?**

*Quick two-parter about images in Claude API requests: can I delete them afterward, and do they end up training models?*

On deletion, the general answer is no: you can't delete images you have sent to Claude. The exception is the Files API, where you upload a file once and reference it by its `file_id`. Images uploaded that way can be deleted through the Files API. On training, Anthropic does not use uploaded images to train models. The API and data retention page explains how long images are kept, and the Anthropic privacy policy page describes how uploaded images and other data are handled.